**Q: I build on MCP and keep wishing my agent could wake up by itself when a PagerDuty alert fires. Is there anything in the protocol for that?**

Yes. SEP-3415, an Extensions Track proposal for the Model Context Protocol (MCP) created on 2026-10-05 and now in Final status, defines an extension called Events for this purpose. Through Events, an MCP client subscribes to things that happen in an upstream system. A PagerDuty incident is one of the proposal's own examples, alongside a Slack message and a GitHub push. When the event occurs, an agent can react to it, and the user does not have to be present at that moment. The extension is defined for protocol revision `2026-07-28` and later.